A photo printing service's engineer added a 30-day snooze button to quiet a control that had already been reported. The snooze expires on a date unrelated to anything in the data.

The daily Security posture check on the Claude Compliance API, which compares stored Activity Feed activities with Security posture endpoint results, ties the silence to a placeholder instead. For decision-table rows 9, 11, and 15, a placeholder is a stand-in record keyed on the control alone. While it is unresolved, flag nothing more for that control. It resolves when any one of these happens:

- A newer activity arrives.
- The attestation shows in the response.
- Two runs in a row fit another row.

One resolution brings a flag of its own: a row 9 placeholder that resolves because the attestation shows as `failed_check_accepted_risk` is flagged for review once.